Three bug reports reach the maintainer of a scholarship-search tool after a settings refactor, and all three are rejected requests. One build misspelled a browsing ability, one added a timeout value beside an on/off switch, and one switched everything off for guest users.

Each build broke a rule for `configs`, the object that adjusts member tools on a client toolset such as `browser_toolset_20260801` or `computer_toolset_20260801`. The Claude API rejects:

- a key that is not a member name,
- any field in a member's value other than `enabled` or `defer_loading`,
- a `configs` that disables every member.

The first build needs the exact member name, and the second needs the extra field removed:

```json
{
  "type": "browser_toolset_20260801",
  "configs": { "javascript_exec": { "enabled": false } }
}
```

For guests who get no browsing at all, the toolset entry is omitted from the Messages API `tools` array.